Leila, a data engineer, spent a week experimenting with the trace options on her team's Claude span export. She no longer remembers the starting values and is considering looking each one up to type it back in.

The `traces` parameter of the Claude API's Update a Telemetry Destination endpoint, `POST /v1/organizations/telemetry_destinations/{destination_id}`, spares her that work. It changes the traces settings of a telemetry destination, the OpenTelemetry endpoint that receives an organization's spans. Sending it as `null` sets every traces setting to its create default:

```json
{"traces": null}
```

When `traces` is an object instead, only the settings inside it change, and omitted settings keep their stored values. Leila could, for instance, send just `traces.max_content_bytes` and leave `traces.content_mode` and `traces.endpoint_url` as they are. The `null` form returns settings to the create defaults, which may differ from values chosen when the destination was first set up.